**Expecting around 1,500 tenants, each with their own custom Agent Skills. Can a tenant ID on each Skill keep them apart, or do I need something heavier?**

Use workspaces. In the Claude Skills API, the workspace is what isolates custom Skills (the instruction-and-script bundles you upload yourself), so giving each tenant a workspace of its own gives its Skills hard isolation from everyone else's.

Your tenant count matters, though. An organization gets up to 1,000 workspaces by default, so at 1,500 you need to ask your account team for more.

Check your platform too. On Claude Platform on AWS and on Claude Models on Google Cloud (Anthropic managed), the cloud provider's IAM decides who can reach a workspace. Review those access rules before you count on workspaces to separate tenants there.